**An `allowedWorkspaceFolders` list with only `~/Documents/Claude`**

When the `allowedWorkspaceFolders` key of Claude Desktop on third-party (3P) lists nothing but `~/Documents/Claude`, the administrator should add `~/Claude/Projects`:

```json
[{"path":"~/Documents/Claude"},{"path":"~/Claude/Projects"}]
```

Without that entry, Claude Desktop 20.24353.0 or later keeps project files in the Documents folder, and a personal iCloud or OneDrive account can sync that folder. Adding the entry does not move everything. A project that already has files in Documents goes on using that folder, and new projects use it too when the user's **Storage folder** is `~/Documents/Claude`.